Renewal is the application's job when it calls Claude Platform on AWS with a token generated from AWS credentials. The SDK will not refresh the token, so an expired one calls for two steps: generate a replacement, then construct a new client. Plan for this at 12 hours at the latest, since that figure is the default as well as the maximum. Expiry arrives earlier if a shorter duration was requested or if the AWS credentials behind the token run out first. These rules govern short-term API keys.